Cuts, captions, reframing and motion graphics can all be directed in a chat once footage has been uploaded, according to a Claude marketplace listing for a talking-head video plugin. Refining the video or exporting it comes next, and for that step the user opens a preview called the AI Producer preview. This workflow of uploading, directing and then refining or exporting belongs to the plugin AI Producer by OpusClip.